**`qbo_accounting_get_ap_aging_detail`**

`qbo_accounting_get_ap_aging_detail` is the QuickBooks tool that the report-builder skill in Anthropic's small-business plugin uses for accounts payable (AP) aging. The skill tells Claude to constrain the call by `vendor_name` or `due_before` and then to sort the returned rows into aging buckets itself. The AP aging summary is never to be used instead. The skill describes a defect in that summary tool: it nets vendor credits into the buckets and reports negative overdue totals.